"I asked for the file and got a description of it." That was the bug report from a data engineer whose Python job was supposed to fetch what was inside a file held by the Claude API. Her code called `client.files.retrieve_metadata(file_id)`.

The Anthropic Python SDK has two methods that take a file ID and send a GET request, and they return different things. `retrieve_metadata` calls `GET /v1/files/{file_id}` and returns `FileMetadata`. The content comes from `client.files.download(file_id)`, which calls `GET /v1/files/{file_id}/content` and returns a `BinaryAPIResponse`.

```python
meta = client.files.retrieve_metadata(file_id)  # FileMetadata
content = client.files.download(file_id)        # BinaryAPIResponse
```

Her fix is to switch the job to `download` on the same `client`, the SDK's client object. The paths show the difference as well, since only the download path ends in `/content`.